**Answers that stop short once the budget is gone**

An answer that ends early during adaptive thinking trials on the Claude API may have exhausted its token limit, which thinking and the reply share. Look at the response's `stop_reason`. If the value is `max_tokens`, the request needs more space or shallower thinking. More space comes from increasing the `max_tokens` parameter. Shallower thinking comes from choosing a lower `output_config.effort` level, the depth control that took the place of extended thinking's `budget_tokens`.